Banking, investing, and advisory teams that need to research, run diligence, and produce their deliverables can find a platform for that work on the Claude Marketplace. Its tagline reads "Make every deal and investment decision with everything your firm knows," and it is categorized as a financial services AI platform that is "Powered by Claude". The product is Hebbia.